For GitHub access from Slack, add repositories to the Claude Tag Bundle. For a service that asks for no credential at all, allow its host. When a service relies on an OAuth sign-in, a client secret or another such method, go to claude.ai and add a connector to the Bundle. Each of these three routes takes the place of a Bundle credential, the stored secret that Claude Enterprise organizations add through the beta Claude Tag API.